**I just brought my memories over from another AI tool, and Claude is showing a button called "See what Claude learned about you." What happens if I click it?**

Clicking it starts a new conversation with this prompt:

```
I updated my memory. What did you learn about me?
```

It's a quick way to hear from Claude what it took from your memory import. The button works this way on both the new and the legacy memory experience. On the legacy experience (Memory under Settings > Capabilities, or a "Generate memory from chat history" setting), updated memory appears within 24 hours of the import, so allow for that wait before judging the results.